**Q: Could I have Claude log into my banking app and tidy up my accounts for me?**

Anthropic advises against it. For computer use, the beta feature (Pro, Max, and Ultra plans) that lets Claude click and type in your apps through Claude Cowork or Claude Code in Claude Desktop, the recommendation is not to grant permission to sensitive apps such as banking, healthcare, or government apps. Anthropic strongly advises against using it to manage or act on sensitive information, including but not limited to:

- managing financial accounts or investments
- handling legal documents or contracts
- processing medical or health information
- interacting with apps that contain other people's personal information

Your banking idea falls under both warnings. Research or organizing tasks are better places to start.